An HTTP service can accept input and return Claude's replies, but a customer with a question about a policy also needs somewhere easy to ask it. Deploying a Claude-powered support agent therefore includes implementing a UI on the web for interacting with the agent, with user-friendliness as the stated aim. This customer-facing piece, built after the API wrapper, is the web interface.